The per-lever eval and the cutover eval in Claude API cost optimization differ in size. A per-lever eval uses a frozen set of about 20-30 real requests to keep or revert one cost change, and it is acceptable only when trials are repeated until the decision clears the noise. The final production cutover is held to the published bar: around fifty cases and at least five trials per configuration. At either size, a swing of one case does not justify keeping or reverting.